**Q: I assumed the NSA's post-quantum guidance only matters if you run national security systems. We're an ordinary company, so can we skip it?**

You're right about its intended audience, but skipping it would be a mistake in the view of Anthropic Cybersecurity Lead Michael Moore. In his December 18, 2026 article "Seven security projects for defenders to start now," Moore noted that the NSA's post-quantum cryptography (PQC) guidance is written for National Security Systems, and said it is still a good starting point for any security team. He raised it in connection with the seventh project on his list, accelerating the move to PQC, where his suggested first step is to name an owner for the migration and start an inventory covering both key exchange and signatures.